**How to request a page that CAISey cited, in Claude for Financial Advisors**

Claude for Financial Advisors is an Anthropic plugin of workflows for Claude Cowork, published as a reference implementation that is not actively maintained. These are the steps it gives Claude when an advisor wants to look at the page behind a CAIS citation in a document.

**Step 1: find the citation ID.** Citations to CAIS follow one pattern, with the ID near the start:

```
[CAIS citation <citation_id>: <document>, page <pages>]
```

**Step 2: find the session ID.** The document also carries a session link for the CAISey thread that the citation came from. The final part of the link is the session ID:

```
https://members.caisgroup.com/caisey/<session ID>
```

**Step 3: look nowhere else.** Both IDs must come from the document. Claude is told never to list the advisor's threads, read them back or continue them in order to find either value.

**Step 4: make the call.** Claude passes the two values to the CAIS tool `render_citation_page` as `session_id` and `citation_id`. The call puts no question to CAISey and opens no thread.

**Step 5: present the pages, provided that every one came back whole.** Claude can show the result to the advisor. It can instead save each page as a `.jpg` file beside the document, using a tool that writes the file from the result itself, give the file a name drawn from the document and the page, and link to it. Claude also says which document and which page the advisor is seeing.